Model-written Python, executed on the user's own machine through Claude Code's shell tool, is the reason `--dangerously-skip-permissions` is advised only for a non-root user inside a disposable container or VM; anywhere else, commands should be approved by hand. The code is run by the judge sub-agent of `/math-proof:siege` in Anthropic's math-proof plugin, whose unattended form reads the problem from a file and also exists for `solo`:

```
claude -p "/math-proof:siege problem.md" --model claude-opus-5-5 --effort high \
  --dangerously-skip-permissions
```